**Q: Now that Claude can drive my screen, is there any point in keeping my Slack connector? It could just open the Slack app.**

Keep it. In Claude Cowork, connectors, meaning direct integrations with tools like Slack or Gmail, are the fastest and most reliable path, and Claude typically prioritizes the fastest method. Slack shows the gap well: pulling messages through your Slack connection takes seconds, whereas working through the Slack interface on screen takes much longer and is more error-prone. Computer use, the beta feature for Pro, Max, and Ultra plans in Claude Desktop that lets Claude click and type in your apps, is what Claude turns to when it has no connector or tool for the job. Where possible, connect the tools you use most.